**Long conversation, prompt caching on, and the message history suddenly missed the cache. The only change was `auto` to `none`. Related?**

Yes. In the Claude Messages API, sending a `tool_choice` value that differs from the previous request's invalidates the cached messages. `tool_choice` is the parameter that sets whether Claude may, must or can't call your tools, and going from `{"type": "auto"}` to `{"type": "none"}` counts as a change. The effect is limited to that part of the cache: your tool definitions and your system prompt remain cached across the switch. To avoid this particular invalidation, send the same `tool_choice` on consecutive requests of the conversation.